A developer watching output token use has a cheaper and a costlier way to get more updates from Claude Fable 5.2. Asking in the system prompt for a line of intent, short updates and a final recap added roughly 20 percent to output tokens per task in Anthropic's coding tests. Having the harness insert "The user hasn't heard from you in a while: say in a few words what you're doing, then continue." brought the longest silent stretch down by about half without a noticeable token or time increase. That cheaper option is the harness reminder, a beta turn-scoped system message that needs mid-conversation system message support.